**Why Claude Code quits with an "enterprise MCP config" message**

A developer launches Claude Code on their workstation and it stops immediately with `You cannot dynamically configure MCP servers when an enterprise MCP config is present`. Two conditions produce this together. The machine holds an administrator-deployed `managed-mcp.json` that Claude Code is able to read and parse, which gives it exclusive control over MCP servers. The session was also handed extra servers at launch. The source of those extra servers is the `--mcp-config` flag.